**Converting existing tools so that Claude's code can call them**

An agent that already has tool definitions for the Claude API needs two changes to its tool list before Claude can call those tools from code: each tool must name code execution as a permitted caller, and the code execution tool must be in the list. Tools unsafe for repeated or programmatic runs should stay out. This Python code works on a copy of the original `tools` list:

```python
import copy

ptc_tools = copy.deepcopy(tools)
for tool in ptc_tools:
    tool["allowed_callers"] = ["code_execution_20250825"]
ptc_tools.append({"type": "code_execution_20250825", "name": "code_execution"})
```

This is how the Claude Cookbook (November 24, 2025) prepares tools for Programmatic Tool Calling (PTC), which uses the beta messages API.